A junior engineer adds a new tool to a server that connects Claude to her team's agents. Registering the tool throws an error, and she suspects the one-word label she attached to it.

In the Managed Agents MCP server (TypeScript) quickstart in anthropics/claude-quickstarts, that label is the tool's scope. Each tool is registered in `src/tools.ts` with a zod schema and a scope of `"agent"`, `"session"` or `"listing"`. The scope is what runs the `ALLOWED_AGENT_IDS` check, so it is more than a description. Registration throws an error if the scope doesn't match the tool's zod schema.

Her fix is to compare the two and bring them into agreement. One known rule helps: a `"listing"` tool takes no ID, and it has to filter its own results the way `listAgents` does.